Standard seats on the Claude Team plan for scientists cost $0 per user per month, so a workspace in which every seat is a Standard seat gets monthly invoices of $0. Premium seats, the other seat type, cost $15 per user per month. This discounted pricing is for verified research groups and is available for 12 months from sign-up, after which seats renew at the then-current price for the plan.